`IZoomVideoSDKDelegate`, the event callback interface of the Zoom Video SDK for Linux, begins with five session callbacks. According to the API reference in the partner-built Zoom plugin (anthropics/knowledge-work-plugins), `onSessionJoin` and `onSessionLeave` take no arguments, and `onError` takes an error code plus an integer detail code. `onSessionNeedPassword` and `onSessionPasswordWrong` each receive an `IZoomVideoSDKPasswordHandler*` named `handler`.

```cpp
virtual void onSessionJoin() = 0;
virtual void onSessionLeave() = 0;
virtual void onError(ZoomVideoSDKErrors errorCode, int detailErrorCode) = 0;
virtual void onSessionNeedPassword(IZoomVideoSDKPasswordHandler* handler) = 0;
virtual void onSessionPasswordWrong(IZoomVideoSDKPasswordHandler* handler) = 0;
```